**How to set up and start the clinical-trial-protocol-skill**

The clinical-trial-protocol-skill generates trial protocols for medical devices or drugs and is distributed through Anthropic's Life Sciences Marketplace for Claude Code.

**1. Install the skill.**

```bash
/plugin marketplace add anthropics/life-sciences
/plugin install clinical-trial-protocol@life-sciences
```

**2. Install the clinical trials MCP server.** This server supplies the trial lookup tools, and it is a required prerequisite. Either drag and drop its `.mcpb` file into Claude Desktop, or configure it manually in Claude Desktop settings. Step 1 of the workflow automatically tests MCP connectivity at startup.

**3. Learn the two tools.** The tool `search_clinical_trials` finds trials using these fields:

- `condition`: a disease or condition, such as "pancreatic cancer"
- `intervention`: a drug, device or treatment, such as "CAR-T"
- `sponsor`: a sponsor or collaborator, such as "NIH"
- `location`: a city, state or country, such as "Boston"
- `status`: "recruiting" (the default), "active", "completed" or "all"
- `phase`: "1", "2", "3", "4" or "early_phase1"
- `max_results`: 25 by default, 100 at most

The second tool, `get_trial_details`, looks up one trial by its `nct_id`, for example "NCT04267848". It returns eligibility criteria, outcomes, study design and contact information.

**4. Invoke the skill and answer its prompt.** The orchestrator, the top-level file that directs the workflow, prescribes a "SIMPLE START". Claude is told to display the welcome message before anything else, ask whether the user is ready to proceed, and wait for a yes or no. After confirmation, it is to go directly into the full workflow logic and run the subskills, one per step, in sequence.